# Pairing session: a TypeScript developer writes her first Java request

*Mara knows the Claude TypeScript SDK. Tomás is helping her use structured outputs, which make Claude's response follow a JSON schema, from the Claude Java SDK with a raw schema.*

**Mara:** Where do I read `response.parsed_output`?

**Tomás:** That's what `client.messages.parse()` gives you in TypeScript. With a raw schema in Java you make a normal create call, find the text block and decode the JSON yourself. C# does the same with `JsonSerializer.Deserialize`, and Go with `json.Unmarshal`.

**Mara:** How do I state the schema?

**Tomás:** One keyword at a time on `JsonOutputFormat.Schema.builder()`. Each `putAdditionalProperty` call takes the keyword and a `JsonValue`, from `com.anthropic.core`.

```java
AnthropicClient client = AnthropicOkHttpClient.fromEnv();

Map<String, Object> properties = new LinkedHashMap<>();
properties.put("title", Map.of("type", "string"));
properties.put("in_print", Map.of("type", "boolean"));

JsonOutputFormat.Schema schema = JsonOutputFormat.Schema.builder()
    .putAdditionalProperty("type", JsonValue.from("object"))
    .putAdditionalProperty("properties", JsonValue.from(properties))
    .putAdditionalProperty("required", JsonValue.from(List.of("title", "in_print")))
    .putAdditionalProperty("additionalProperties", JsonValue.from(false))
    .build();

OutputConfig outputConfig = OutputConfig.builder()
    .format(JsonOutputFormat.builder().schema(schema).build())
    .build();

MessageCreateParams createParams = MessageCreateParams.builder()
    .model(Model.CLAUDE_OPUS_5_6)
    .maxTokens(1024)
    .outputConfig(outputConfig)
    .addUserMessage("Catalog this: The Salt Road is still in print.")
    .build();

String json = client.messages().create(createParams).content().stream()
    .flatMap(contentBlock -> contentBlock.text().stream())
    .findFirst()
    .orElseThrow()
    .text();

JsonNode book = new ObjectMapper().readTree(json);
```

**Mara:** So the schema goes into a `JsonOutputFormat`, that goes into an `OutputConfig`, and that goes into the params.

**Tomás:** Yes. Import those two classes from `com.anthropic.models.messages`. The client comes from `AnthropicOkHttpClient.fromEnv()`.

**Mara:** And the stream at the end?

**Tomás:** The `flatMap` narrows the content to text blocks, and `findFirst().orElseThrow().text()` returns the first one's JSON. Jackson's `readTree` turns that string into a `JsonNode`.

**Mara:** My real schema has an array of authors.

**Tomás:** Open `StructuredOutputsRawExample.java` in `anthropics/anthropic-sdk-java`. It's a longer example with nesting, arrays and descriptions.